**The dependency map**

The dependency map, in Anthropic's process for code migrations with Claude Code, shows which files to migrate first and which to keep in the same batch. Some languages and codebases have explicit manifests that make this easy. Legacy codebases and many popular languages, such as C/C++ and Python, need their dependencies discovered and mapped. Claude Code can deploy agents to create and run a deterministic script that produces the map. The prompt in Anthropic's Migration starter kit uses a workflow to create a review-and-fix loop, but the kit is a generalized template and is not what the Bun or TypeScript ports ran on.